**Specification: a validator for tool-result messages sent to the Claude Messages API**

This validator inspects a follow-up request before it is sent. Its scope is the reply to a `tool_use` response in which client tool calls (run by your code) appear alongside a server tool block that has no result yet, on requests without Resumable Messages (beta). Every rule guards against a 400 `invalid_request_error`.

| Rule | Error text if broken |
| --- | --- |
| Each client `tool_use` block has a `tool_result` | `` `tool_use` ids were found without `tool_result` blocks immediately after `` |
| Nothing precedes the `tool_result` blocks | `` `tool_use` ids were found without `tool_result` blocks immediately after `` |
| Nothing follows the `tool_result` blocks | ``was found without a corresponding `web_search_tool_result` block`` |
| Nothing follows them, under programmatic tool calling | `only tool_result blocks are allowed` |
| `tools` still defines the waiting server tool | ``but no `web_search` tool was provided`` |

**Notes for implementers**

The first two rules share one message, so the API's text alone does not separate a dropped result from leading content. The validator should report them as distinct findings.

Tool names in the table are those for web search. Log matching must allow for other server tools, whose names differ.

Programmatic tool calling means that code inside the `code_execution` tool makes the client calls. Its own result block appears only when that code completes, possibly after several rounds of tool results, so the rules apply on each round.

Trailing content is refused because it would end Claude's turn while the server tool is still waiting. When the validator finds such content, the caller should queue it, keep continuing until `stop_reason` is something other than `tool_use` or `pause_turn`, and then add it to the same `messages` list as a fresh user message.